A checklist drafted at a cruise line puts "remove the stale certificate" on line one, ahead of any testing of the shore-excursion tools that Claude calls. That order is backward.

When a Claude Enterprise MCP tunnel switches to a certificate authority (CA) that setup added after the stored one was lost, the old CA is revoked last. Three checks must succeed first, in this order:

1. `openssl verify` prints `OK`, showing that the stored CA signed the stored server certificate.
2. The CA fingerprint printed from the install matches the CA that setup added, as compared by an Owner (Owner or Primary Owner).
3. A tool call test through the tunnel passes.

The order matters because requests fail immediately on any install that still uses a revoked CA, until an Owner adds it again or you replace it. Research preview tunnels need release 3.0.0 or later for these steps.